**Python beginner here. What does a loop that collects a whole day of Claude Code analytics look like?**

There are three steps. Send the first request to the Claude Code Analytics API, optionally with `limit` (records per page). If the response has `has_more` set to `true`, repeat the request with `page` set to the returned `next_page` cursor. Stop once `has_more` is `false`. Here it is with Python's `requests` library and an Admin API key:

```python
import os, requests

url = "https://api.anthropic.com/v1/organizations/usage_report/claude_code"
headers = {
    "anthropic-version": "2026-10-21",
    "x-api-key": os.environ["ANTHROPIC_ADMIN_KEY"],
}
params = {"starting_at": "2025-09-08", "limit": 100}
records = []
while True:
    body = requests.get(url, headers=headers, params=params).json()
    records.extend(body["data"])
    if not body["has_more"]:
        break
    params["page"] = body["next_page"]
```

Note that `starting_at` stays in every request, including those that carry the cursor.